For 825 days, the P-384 certificate authority certificate made while installing the self-hosted Claude Managed Agents egress gateway on Kubernetes stays valid. It goes to two places. The `cma` namespace gets a TLS secret with both certificate and key, through `kubectl -n cma create secret tls cma-egress-ca --cert=egress-ca.crt --key=egress-ca.key`. The `cma-server` namespace gets a ConfigMap with the certificate alone, through `kubectl -n cma-server create configmap cma-egress-ca --from-file=ca.crt=egress-ca.crt`. The private key would let its holder impersonate any website to your sandboxes, so once these objects exist, delete the file `egress-ca.key`.